**My bot sent the user nothing. Did the call fail?** *The Claude Messages API request succeeded, `stop_reason` says `tool_use`, and there's no reply text to display. I treat every successful response as finished.*

Nothing failed, but that response isn't finished. A `stop_reason` of `"tool_use"` means Claude asked for one of your tools and stopped there. Run the tool, then send another request that carries its result. Keep going until a response arrives with `"stop_reason": "end_turn"`, which closes the loop. In Anthropic's weather example with `claude-opus-5-6`, the first response stops on `tool_use` and the second, holding the packing advice, stops on `end_turn`. These two values aren't the only stop reasons the API returns, so don't write code that assumes every response has one of them.